**Unlucky runs versus long jobs**

Two Claude API tasks can both land in the slowest percentile for different reasons. One stalled or happened to sample a slower path. The other simply contains a lot of work. Starting over in parallel is expected to help mainly with the first kind, since repeating a lengthy job takes a lengthy time again. This distinction decides whether hedged requests, second attempts begun at a deadline, are worth using, and only for operations safe to run twice.